A design conversation about a recipe app loses its value if the summary drops the agreed entity names, field names or the user's latest open request. Name those items in the prompt, and add a line such as "Do not call tools; respond with the summary text only." Claude sees the full conversation and its earlier thinking whether you supply such a prompt or rely on the default, so the prompt steers what is kept. In Claude API on-demand compaction (beta `compact-2026-09-04`), this text is sent as the `instructions` value inside `compaction`, alongside `"type": "summarize"`.